**Code review: a first prompt for Claude's Excel Skill**

The change under review builds a prompt for the `xlsx` Skill, sent to `claude-sonnet-5-5` through the beta Messages endpoint of the Anthropic Python SDK (2.0.0 or later). The comments compare it with the practices in the Claude Cookbook notebook "Claude Skills for financial applications" (October 15, 2025).

```python
prompt = "Make a spreadsheet with everything about our 2024 finances on one sheet."
```

**Comment 1: the prompt holds no figures.** Extract or compute the values in Python first, then insert them with an f-string. Here `financial_statements` is a pandas DataFrame with a `Category` column and one column per quarter.

**Comment 2: the workbook has no stated structure.** Describe it sheet by sheet: give the sheet count, name each sheet, list its rows or metrics, and name the formulas, formatting and chart.

**Comment 3: one sheet is doing every job.** Give each sheet a single purpose, such as P&L, metrics or charts. Start with a simple version and add complexity incrementally.

**Comment 4: when more data is added, keep it structured.** JSON or CSV uses tokens more efficiently than the same data written as prose.

The suggested revision:

```python
revenue = financial_statements[financial_statements["Category"] == "Revenue"]
values = [revenue[q].values[0] for q in ["Q1_2024", "Q2_2024", "Q3_2024", "Q4_2024"]]
revenue_text = ", ".join(f"Q{i + 1}: ${v / 1000000:.1f}M" for i, v in enumerate(values))

prompt = f"""
Create a financial dashboard Excel workbook with 2 sheets:
Sheet 1 - "P&L Summary":
- Revenue: {revenue_text}
- Add a Total column with SUM formulas
- Apply currency formatting and bold headers
- Add a simple bar chart showing quarterly revenue
Sheet 2 - "Key Metrics":
- Average Quarterly Revenue: AVERAGE formula
- Best Quarter: MAX formula to identify
Apply professional formatting with borders, bold headers, and currency formats.
"""
```